AWS CloudTrail data events and Data Access logs in Cloud Audit Logs are the cloud provider logs that audit Files API requests on two platforms. Turn on CloudTrail data events for Claude Platform on AWS. Turn on Data Access logs for Claude Models on Google Cloud (Anthropic managed). The Google Cloud logs can miss actions taken in the Claude Console; for those, turn on the Compliance API and use its Activity Feed.